Testers of a climbing-gym training assistant report that a streamed reply sometimes ends with no real answer, even though backup models are configured. The developer had assumed that a refusal could never reach the interface.

The app uses client-side fallback, beta middleware in the Claude SDKs that resends a refused request to the next listed model. In a stream, the middleware retries only some refusals. Others pass through, so streaming code has to check the stop reason, the response's record of why generation ended, even with the middleware installed. The Client-side fallback reference page lists the refusals that aren't retried.

When a retry does take place, the app has no second stream to open. The middleware adds the fallback model's events to the stream already in progress, and the existing loop keeps reading. The missing piece is a stop-reason check on the final message.